`allowed_callers` on a tool definition affects what `tool_choice` may name in a Claude API request that uses programmatic tool calling (Claude invoking tools from code, which requires `code_execution_20260120` or later). When a tool's `allowed_callers` leaves out `"direct"`, pointing `tool_choice` at that tool produces an `invalid_request_error`. Two repairs exist. One is to put `"direct"` into that tool's `allowed_callers`. The other is to drop the tool from `tool_choice`, leaving Claude to call it from its code.